A command-line tool for sailors answers questions such as whether tomorrow suits a crossing. Claude may call the forecast tool along the way, but the developer has no interest in the intermediate messages and wants one Go call that hands back the finished answer.

`RunToCompletion` on the Anthropic Go SDK's beta tool runner does that. Given a `runner` created by `client.Beta.Messages.NewToolRunner`, it runs the tool loop until Claude produces a final response:

```go
message, err := runner.RunToCompletion(context.Background())
if err != nil {
    log.Fatal(err)
}
```

The call returns a `*BetaMessage` and an error. The answer is not a bare string: `message.Content` is a `[]BetaContentBlockUnion`, so the program loops over it and narrows each block with `AsAny()` to reach the text. Should the tool later need to display progress, the runner also offers an `All()` iterator over each message and `NextMessage()` for step-by-step iteration.